Nobody is signed in at 3 a.m. when a speech-drafting service for trade associations works through its queue, and the developer wonders whose identity those Claude calls should carry if each association is to pay its share.

The answer on Claude Platform is a service account: a non-human account in the developer's Claude organization. With Linked billing (beta), where customers pay for usage through their own Claude organizations, the back end calls the Claude API as such an account, and exactly one account may bill the linked customers.

An Admin designates it on the app's **Client authentication** tab in the Claude Console: select the account under **Operator service account** and click **Save**. The chosen account can't already be the operator of another app, since each app needs its own. A second product would need a second service account.